A data scientist, Amara, wants to measure interview transcripts before asking Claude to summarize them. Her helper function builds every URL by appending `/v1/messages/count_tokens` to a base address, and her lab uses Claude through Google Cloud (Google managed).

That shortcut doesn't match this route. Claude's Token Count API, which returns a Message's input token total without creating the Message, is reached on Google Cloud (Google managed) with a POST request to a path ending in `count-tokens:rawPredict`:

```
https://aiplatform.googleapis.com/v1/projects/$ANTHROPIC_VERTEX_PROJECT_ID/locations/global/publishers/anthropic/models/count-tokens:rawPredict
```

The host is `aiplatform.googleapis.com`, her project ID follows `projects/`, and the rest runs through `publishers/anthropic/models/`. The final segment is spelled with a hyphen and a colon. Amara gives this platform its own full URL in the helper. The `/v1/messages/count_tokens` ending still applies to Google Cloud (Anthropic managed) and Microsoft Foundry.